A team lead named Marcus is reviewing a proposal from one of his engineers, who wants to install a Claude Code plugin for the team's Workday projects. The proposal keeps mentioning an agent, and Marcus wants to know whose agent it is and what it was made for before he agrees.

The agent in question is Workday Developer Agent. It belongs to Workday, and it is Workday's purpose-built agent for developing Workday Extend apps, meaning that this kind of development is the specific job it was designed to do. The plugin his engineer wants, Workday Developer Agent for Claude, is the piece that lets developers use that agent from Claude Code. Marcus can therefore keep the two apart: the agent is Workday's tool for Extend app development, and the plugin is the route to it from Claude Code.